A placeholder standing where non-text file content would have been tells a reviewer that the transcript belongs to a session from a user's machine, a local session in the Claude Enterprise Compliance API. When that kind of content is simply left out, the behavior matches remote sessions. In both families, file contents are text only and visible solely through the transcript's tool calls. A log that lists file paths, with contents added only for Claude Code through an optional setting that caps their size, is OpenTelemetry logging, the alternative for Cowork and Claude Code.